Where should a label go that marks several Claude requests as one ongoing chat? The builder of a houseboat-rental helpdesk tried adding it beside `model` and `max_tokens`, treating it like any other request field.

In the Anthropic TypeScript SDK, OpenTelemetry settings for a single call belong in the request options, the second argument, which is separate from the body. OpenTelemetry is the tracing framework that records each call as a span, a timed record of one operation. A conversation ID for one call is set through `openTelemetry.conversationId`:

```typescript
const message = await client.messages.create(
  { model: "claude-opus-5-6", max_tokens: 1024, messages: [{ role: "user", content: "Hello, Claude" }] },
  { openTelemetry: { conversationId: "conv_42" } },
);
```

The first object is the Messages API body, and the second holds the option. Because the setting is per call, the helpdesk passes its thread's ID with every request that should carry it.